Separating eligible traffic, under the Platform Zero Data Retention terms for Claude Platform, splits requests to the models that your terms cover into two groups. Requests for eligible customers ("end customers") go through a workspace with zero data retention (ZDR). Requests for end customers who aren't eligible go through a separate workspace with 30-day retention. An eligible end customer who serves Claude to customers of their own can get ZDR only for internal use, so send the rest of their requests through the 30-day retention workspace.